A hash tile is a block of concatenated 32-byte SHA-256 hashes from the Access Transparency transparency log (beta), and it is the unit from which tlog-tiles clients compute proofs themselves. The Compliance API returns one as `application/octet-stream` from `GET /v1/compliance/transparency_log/tile/{level}/{index}`. Addresses match the C2SP tlog-tiles specification exactly: the `{level}` and `{index}` path grammar, the `x001/234` index form used for large trees, and the `.p/{width}` suffix that marks a partial tile.